Binder Gauntlet, Anthropic's skill for designing and checking de novo miniprotein binders, requires experimental structures of the target domain from the Protein Data Bank. Its guide says the set should include complexes with natural partners or existing binders if such complexes exist. They serve two purposes: they show which surfaces of the target are functional, and they supply the positive controls that pass through the same screen as the new designs.